An editor assembling a booklet of contest solutions wants neatly typeset pages, but not before the mathematics has been checked. In Anthropic's math-olympiad plugin for Claude Code, the steps run in that order. The plugin has a presentation pass, a formatting step that produces clean LaTeX/PDF output, and it comes only after verification passes. Verification in math-olympiad means that a verifier reads the clean proof without the solver's reasoning trace and puts adversarial questions to it. For the editor, the typeset version follows a passed check. The plugin is also designed to say "no confident solution" rather than bluff when it has no solution it trusts.